# Walkthrough: handling a "You should know" note in Claude Code

Priya has enabled "You should know", the built-in Claude Code plugin (v2.1.287 or later) that flags something she may have missed. Midway through a long analysis, a note appears above her prompt input with `1: Learn more`, `2: Knew this already` and `0: Dismiss`.

To answer, the input must be empty and she must type only the digit. Typing `2` would close the note and mark its topic as known. Typing `0` would close it and nothing more. She types `1`, and a short explanation opens beneath the note with three further choices:

* **Understood** closes the explanation and marks the topic as known.
* **Chat in main session** quotes the note into her prompt input.
* **Dismiss** closes it and leaves the topic unmarked.

Priya wants Claude to act on the point. The main agent, the Claude doing her task, never sees a note unless she sends it through **Chat in main session**. She picks that, adds her question after the quoted text, and submits.

Weeks later she wants to reset the topics she marked as known. Claude Code stores them, along with recent notes, under `~/.claude/plugins/store/` in a file whose name begins with `cc-plugin-you-should-know`. It removes that file automatically once no session has read or written it for the number of days set in `cleanupPeriodDays`. Rather than wait, she closes every session and deletes the file herself, since it should be removed only while none is running.